Google is blocking the developers of an aquarium's exhibit-label writer from Claude's web console, and the administrator has never configured that app.

For Claude Models on Google Cloud (Anthropic managed), an administrator with the **Service Settings** privilege adds the Claude Console as a new app in the Google Admin console:

1. Open **Security > Access and data control > API controls** and click **Manage App Access**.
2. Click **Configure new app** under **Configured apps**.
3. Enter this client ID, click **Search**, and click the app in the results:

   ```text
   713353885684-ipfv4m15r2hpjl35kb76napu1lghk3mc.apps.googleusercontent.com
   ```

4. Choose the **Scope** (everyone or selected organizational units) and click **Continue**.
5. Choose **Access to Google data** and click **Continue**. **Trusted** is only for when neither **Specific Google data** nor **Limited** can be used.
6. Review the settings and click **Finish**.

Changes can need up to 24 hours. An app that is already listed or pending review skips the search.